# How to move a team's Claude Desktop sessions onto one shared machine

Claude Desktop can run Claude Code in a local session, on the user's own computer, or in an SSH session, on a remote machine. These steps, for users who sign in to Desktop with a Claude account, turn off local sessions and limit SSH sessions to a single host.

**1. Write the settings.** Three keys in Claude Code's managed settings work together:

```json
{
  "disableDesktopLocalSessions": true,
  "sshConfigs": [
    {
      "id": "shared-dev-vm",
      "name": "Shared Dev VM",
      "sshHost": "dev.example.com"
    }
  ],
  "sshHostAllowlist": ["dev.example.com"]
}
```

The first key turns local sessions off. It takes the JSON Boolean `true` and requires Claude Desktop v1.37937.0 or later. With it set, Desktop also refuses an SSH connection back to the user's own computer. The `sshConfigs` entry gives everyone a saved connection, and `sshHostAllowlist` limits SSH sessions to that connection's host.

**2. Deploy to each user's computer.** Use Claude Code's mobile device management (MDM) policy if the computer has one. Otherwise use the `managed-settings.json` file.

**3. Find the connection.** On a computer that received the settings, restart Desktop, go to the **Code** tab, and open the environment selector. Shared Dev VM should appear under **SSH** or **Other machines**. If you don't see it, open the **SSH**, **More**, or `Show <count> more` row.

**4. Try a host that should be refused.** Add an SSH connection whose hostname is absent from the allowlist, such as `other.example.com`, and select **Test connection**. The message `Connection failed: Blocked by policy` confirms that the allowlist applied.